The `session.usage` event holds cumulative figures for a Claude Managed Agents (beta) session. It is a snapshot of usage to date and of the tracked list cost, and it carries the session's usage totals. A budget is included only when the session has one. A budget's amount is expressed in cents, so "500" means $5.